**Q: We already run the "Claude Code and Cowork (local mode)" HIPAA configuration. What does the unified one actually add?**

Four features. Today your Business Associate Agreement (BAA) with Anthropic covers chat, Claude Code (local mode) in the terminal and the Code tab of Claude Desktop, and Cowork (local mode) in Claude Desktop. Unified Claude, Claude Code cloud sessions, scheduled tasks in the cloud, Remote Control, and Cowork in the cloud aren't available to you.

The unified HIPAA configuration, an Enterprise plan setting, keeps that coverage and adds unified Claude (chat and Cowork combined), cloud sessions, cloud scheduled tasks, and Remote Control. Each is covered once an Owner has it turned on. Cowork in the cloud stays unavailable.